Priya runs a regional sales team, and what she knows about her people is scattered across meeting notes, feedback, goals and written updates. She already works in Claude most of the day and wonders whether that information could reach her there.

The Claude marketplace lists a plugin for this called Lattice, under the tagline "Lattice, wherever you work." Its connection to Claude is named Lattice MCP. According to the listing, Lattice MCP connects performance-management context into Claude, and the context it names is the kind Priya has: meetings, feedback, goals and updates. The listing reasons that performance management happens in all of those places and not only in dedicated software. To get started, Priya opens the Lattice page on the Claude marketplace and selects "Add to Claude," a link that opens in a new tab.